**Which events can have their own sound in a Claude Code theme?**

Seven, each defined under `cues` in the `sound` you pass to `$.theme.set`. The Claude Desktop app's Code tab (Claude Code v2.1.329 or later) plays them automatically once the user has turned theme sound on:

- `cues.send`: the user sends a message.
- `cues.tool`: Claude begins a tool call.
- `cues.compact`: the conversation gets compacted.
- `cues.done`: Claude finishes a turn, except when the user stopped it or queued another message.
- `cues.ask`: a permission prompt or a question appears.
- `cues.error`: a turn ends in an error.
- `cues.click`: the user clicks background that no message, control, or panel covers.

Fewer cues play while a prompt is unanswered, during speech, or when the window lacks focus.